**Q: Solo developer here. If I pay for Ultra, do I get Code Review and PR Steward in Claude Code? What about Claude Approvals?**

Ultra gets you none of the three. Code Review, PR Steward, and Claude Approvals are available only on the Team and Enterprise plans. Pro, Max, and Ultra all lack them.

Moving from Max to Ultra makes no difference here, because Max and Ultra have the same features in Claude Code. To use any of these three, you need to sign in to Claude Code with a claude.ai account on a Team or Enterprise plan. Both plans list all three as available, so Team is enough and you don't need Enterprise for them.